**Troubleshooting: a parameter doesn't appear in an MCP prompt's text (Python)**

**Symptom.** A client requests a prompt from a Python Model Context Protocol (MCP) server, and the text that reaches Claude doesn't contain the document id that was supplied.

**Background.** An MCP prompt is a set of user and assistant messages. On request, the server returns them as a list that can go straight to Claude, so a mistake in the server's prompt text travels along with the messages.

**Look at the generated messages.** The MCP Inspector shows what the prompt produces. Open its Prompts section, pick the prompt, and fill in any required parameters, such as `outlook.pdf` for `doc_id`. The Inspector displays the messages that would be sent to Claude. This view confirms two things: whether variables are interpolated correctly, and whether the message structure is the expected one.

**Check the parameter in code.** A prompt parameter is a function argument described with `Field(description=...)`, and an f-string can insert it into the text. With `mcp`, `Field` and `base` already available:

```python
@mcp.prompt(
    name="format",
    description="Rewrites the contents of the document in Markdown format."
)
def format_document(
    doc_id: str = Field(description="Id of the document to format")
) -> list[base.Message]:
    prompt = f"""
The id of the document you need to reformat is:

{doc_id}
"""
    return [base.UserMessage(prompt)]
```

If the Inspector shows the literal text `{doc_id}`, make sure that the string starts with `f`. If no id appears at all, make sure that the text contains the `{doc_id}` placeholder. A correct run of this function yields one message with the role "user" that includes `outlook.pdf`.

**Prevention.** Run this Inspector check before the prompt is used in a real application.